**Q: Why are there two blocks of sample wording under Clinical Monitoring in the NIH/FDA template that comes with Anthropic's clinical-trial-protocol skill? Do I use both?**

They are alternatives, separated by "OR" in Section 10.1.7 of the template in the anthropics/healthcare GitHub repository. One example text is for trials that use a separate clinical monitoring plan (CMP), and the other is for trials that do not. Both include a line stating that independent audits `<will/will not>` be conducted to ensure monitoring practices are performed consistently across all participating sites. The CMP version extends that line with a second purpose: ensuring "that monitors are following the CMP." Either text is a guide to customize as needed.